**Avoiding repeated creates, repeated events and scattered tokens**

To recognize a repeated meeting-creation request, a high-volume Zoom system can demand that callers attach their own key to each create call; to drop a webhook it has already seen, it can compare a stable key derived from the event. Tokens, meanwhile, can be handed out from one central broker that holds a distributed lock in Redis or through a Postgres advisory lock. The partner-built Zoom plugin's reference "Distributed Meeting Creation and Event Processing with Fallbacks" (anthropics/knowledge-work-plugins) files the first two practices under "Idempotency and dedupe" and the broker under "Token isolation".